Two restrictions went out overnight at the insurance company where Aisha does endpoint support: one group lost the ability to run Claude Desktop coding sessions on their own laptops, and another group lost remote machine connections. She needs a quick visual check for each.

After restarting Claude Desktop on a computer that received Claude Code's managed settings, she opens the environment selector in the **Code** tab. With `disableDesktopLocalSessions` set to `true` (Claude Desktop v1.37937.0 or later), the computer she is testing appears grayed out or is missing from the list. With `sshHostAllowlist` set to the empty array `[]`, which turns SSH sessions off, the selector lists no saved connection and the **Add SSH connection** option has disappeared. These checks are for users who sign in to Desktop with a Claude account.